**A conversation at a model upgrade: which code execution version, and what to log**

Two engineers were updating a Claude API research pipeline that uses the code execution tool with programmatic tool calling, the feature that lets Python in the sandbox call the request's other tools.

"We're on `code_execution_20260120`, and it works," Priya said. "Why touch it when we adopt the new model?"

Tomás answered that older tool versions carry no guarantee of staying compatible with newer models. A team adopting a model should check version support and prefer the newest version its integration supports. He added that a sibling service on the Python-only `code_execution_20250522` had a migration path to the latest version as well.

Priya worried that a new runtime would mean retesting everything. "There isn't a new runtime," Tomás said. "`code_execution_20260521` runs on the same one. Its tool description just tells Claude that every Python cell in programmatic tool calling is limited to 90 seconds of wall-clock time, so Claude can budget the slow cells."

She asked what the logs would show when a cell still ran too long. Tomás explained that the result looks normal in form, with a non-zero `return_code` and a `detection_timeout` status message in the output. Their alerting matched only `execution_time_exceeded`, which is the error code for a whole tool call exceeding the maximum execution time, so they agreed to track the two cases separately.

"And going back to `code_execution_20250825` to keep things simple?" Priya asked. Tomás pointed out that the pipeline also uses `web_search_20260209`. That tool, `web_fetch_20260209` and their later versions require `code_execution_20260120` or later as their code execution version.